Changing the **Model** setting of a Claude Tag scope (a channel, a workspace, or the organization) affects both new and ongoing work in Slack. New sessions start on the new model. A thread already underway switches at the next message anyone posts in it, unless someone in that thread has already had Claude switch models. To confirm what a scope is running, check the footer of a Claude reply, which names the model that handled it.